The prefixes `ccpool_` and `env_` tell apart the two things that one setting of a Claude Tag Slack channel can point to. The first marks the identifier of a self-hosted runner pool, and the second marks the environment in which Claude's sessions run. Either kind arrives in the same field when the channel is read with Anthropic's public beta Terraform provider: `settings.environment_id` on the `anthropic_beta_claude_tag_slack_channel` data source.

```hcl
locals {
  # starts with env_ or ccpool_
  env_or_pool = data.anthropic_beta_claude_tag_slack_channel.example.settings.environment_id
}
```